To report unacceptable behavior in Anthropic's K-12 teacher skills project, such as harassment, intimidation or a personal attack, a participant contacts support@anthropic.com. The instruction covers witnesses as well as the people directly affected: "If you experience or witness unacceptable behavior, contact support@anthropic.com." That sentence is the "Reporting" part of the Code of Conduct in the GitHub repository anthropics/k12-teacher-skills.